# Session review: Claude Code edits a file that changed underneath it

This review follows one Claude Code session in which a developer and Claude both touch `src/api/config.py`. The Edit tool replaces an exact `old_string` with a `new_string`.

**Step 1. Claude runs `head src/api/config.py`.** No separate Read call is needed afterward. `head` is among the Bash viewing commands that allow an edit, along with `cat`, `nl`, `bat`, `batcat`, `tail`, `sed -n 'X,Yp'`, `grep`, `egrep`, `fgrep`, and `rg`. The allowance holds only for one file with no pipe or redirect, and only if some of the file's text was printed; an `rg` search with zero matches would have left the read-before-edit check in force. The view also made Claude Code load the subdirectory `CLAUDE.md` and path-scoped rules that apply to this file.

**Step 2. The developer saves an unrelated change near the bottom of the file.**

**Step 3. Claude edits `RETRIES = 3`.** The edit applies even though the file is newer than Claude's view. The string matches the current content exactly and in one place, and Claude Code can read the file without prompting. The result mentions that the file carries other changes, which tells Claude to re-read before edits that rely on surrounding content.

**Step 4. What would have forced a re-read first.** Had the developer rewritten the `RETRIES` line, `old_string` would be stale. Had they added a second identical line, it would match twice without `replace_all`. In both cases Claude reads the file again before editing. For the duplicate, it then supplies more context or sets `replace_all: true`.